Priyanka maintains an internal operations service written in TypeScript. Her team wants to hand long jobs to agents that Anthropic manages, but her installed Anthropic client, locked at 0.84.0, offers nothing for that.

The feature she wants is Claude Managed Agents, and her lock predates it. The Anthropic TypeScript SDK (anthropic-sdk-typescript) added support for Claude Managed Agents in version 0.86.0, released on 2026-04-08. Raising the dependency to 0.86.0 or later brings that support in.

Her teammate also wants to try the advisor tool. That tool arrived one day later, as a beta, in version 0.87.0 on 2026-04-09. Version 0.86.0 is therefore enough for Managed Agents alone, while a project that needs both Managed Agents and the beta advisor tool has to be on at least 0.87.0.